**What gets stored when I use Claude structured outputs?**

*Does using a JSON schema with the Claude API change what is retained? And is `strict: true` on tools treated differently?*

Structured outputs has qualified eligibility for zero data retention (ZDR), and restrictions apply to Covered Models. Neither your prompts nor Claude's outputs are stored. The one thing cached is the JSON schema itself, and it is kept for up to 24 hours counted from its last use.

Strict tool use, which you turn on by setting `strict: true` on a tool, falls under the same terms. It runs through the same grammar pipeline as JSON outputs, so the same caching of the schema applies.